**We use Auth0 as the authorization server for our MCP server. A customer wants their own corporate IdP to decide which employees get in. Can Auth0 do that on any plan?**

Auth0's support is gated by plan. For the MCP Enterprise-Managed Authorization extension, Auth0 accepts ID-JAGs (Identity Assertion JWT Authorization Grants, the tokens an enterprise identity provider issues to an MCP client) through a feature called Cross App Access for Resource Apps. That feature is in early access on the Enterprise, B2B Pro, and B2B Essential plans.

Auth0 validates ID-JAGs that come from an external OIDC or SAML enterprise connection, which in this case would be the customer's IdP. Its documented role is accepting. No issuing support is recorded for Auth0, though an unrecorded role is not necessarily an unsupported one.